**What lets a managed agent run autonomously**

For an agent in the Claude Managed Agents beta to run autonomously, it has to be tied to an environment, credentials and initial events, and it may also be given a schedule. One example is an agent that compiles yesterday's orders into a report every weekday morning. The configured agent instance that holds these bindings together is called a deployment, and the Claude API retrieves one with `GET /v1/deployments/{deployment_id}`.